**Our MCP tunnel was installed by the Helm chart as release `docs-tunnel`. If I run the setup binary by hand in a pod, does it target the same secret?**

Only if you name that secret. In MCP tunnels on Claude Platform (research preview), the Helm chart explicitly passes `--output k8s-secret:<release>`, which for you is `k8s-secret:docs-tunnel`. The binary's own default differs: when the setup component auto-detects that it is running in a Kubernetes pod and no `--output` is given, it uses `k8s-secret:mcp-tunnel`. To match the chart's destination on a manual run, spell it out:

```bash
setup renew-cert --output k8s-secret:docs-tunnel
```

The same default and the same chart behavior apply to `setup init`.